**Which version string gives Claude shell access today?**

When a new integration needs Claude to propose shell commands, the tool definition has to carry a version in its `type` field, and the developer will want the current one. For the Claude API bash tool, whose status is stable, that value is `bash_20250124`. With the Anthropic Python SDK it appears in the `tools` argument of a Messages request:

```python
tools=[{"type": "bash_20250124", "name": "bash"}]
```